Elevated roles and sensitive data stored within knowledge bases are security risks that an organization using Claude may want to identify. A connector that flags risks like these, and that also discovers AI projects, models, and users, is available from Wiz. It works through the Claude Compliance API, the interface that brings Claude activity into existing security tools. Access to that API comes with Claude Enterprise plans and is also open to Claude Platform customers.